The `inference_geo` request parameter controls data residency on Claude Models on Google Cloud (Anthropic managed). Left out, it takes the value `"global"`. Set to `"us"`, it keeps inference in the US and the request costs 1.1x the price:

```json
{ "inference_geo": "us" }
```

The value has to be present on each request. A workspace-wide change is not an option on this platform, because the workspace's geo settings are read-only.